"Scaling Claude with Cost Controls" is a webinar from Anthropic, offered on demand, that runs 45 minutes. Anthropic describes it as a practical session on cost controls in Claude Enterprise. Important settings are demonstrated throughout the session, and it also addresses how best to think about deploying Claude across an organization. The featured speaker is Mark Dominguez, who works in Customer Success at Anthropic.